# Guest Mode in Zoom Apps: The Problem and the Model

Not everyone in a Zoom meeting has authorized the Zoom App running in it. The Zoom plugin, a Claude plugin for planning, building and debugging Zoom integrations, addresses this case in a Guest Mode example. The plugin sits in the `partner-built` folder of Anthropic's `knowledge-work-plugins` GitHub repository, and the example is the file `examples/guest-mode.md` inside its `zoom-apps-sdk` skill. Its subject is how to handle unauthenticated meeting participants who haven't authorized the app.

## Who arrives unauthenticated

The example describes external guests as non-Zoom users or users who haven't installed the app. When a meeting includes such guests, they enter the app in an unauthenticated state. Guest mode lets the app request authorization from them progressively.

## The progression

Three authorization states follow one another in order:

1. **Unauthenticated.** The participant has no Zoom identity and sees a limited UI.
2. **Authenticated.** The participant has a Zoom identity and can be sent through `promptAuthorize`, the Zoom Apps SDK call that asks a user to authorize the app.
3. **Authorized.** OAuth tokens are in place, the participant has full app access, and all APIs are available.

## When the host requires authorization

Meeting hosts can require all participants to authorize before they use the app. This requirement is configured in the Marketplace app settings, under the "Guest Mode" feature. With it enabled, users in the first two states, unauthenticated and authenticated, see the authorization prompt immediately.